**The Viewer role and file downloads**

The **Viewer** role is enough for people in your Team or Enterprise organization to save files from most Claude Code artifacts you share with them. Artifacts are web pages on claude.ai that can offer a generated file through a download control. When someone with **Viewer** can't save a file, try giving them a higher role, such as **Commenter**, in the share dialog. People outside your organization whose only access is a public link can't use the download control at all.